**Q: I've built agents before, and the infrastructure always ate the schedule. What does the architecture of Anthropic's buying agent look like, and what did the team have to build itself?**

The design is small. Anthropic sales development leader Carl Johnson wrote on September 30, 2026 that the buying agent, which guides prospects toward purchasing Claude, consists of a prompt, a handful of tools and Claude, running on Claude Managed Agents (beta). The platform handles hosting, session management, tool orchestration and the agent loop. Because that infrastructure was provided, Johnson said, the team spent its time on the three things that are specific to selling: the prompt, the tools and the knowledge base.